Suppose a Claude app has a bug in how it assembles context, connects tools or retries failed requests. An eval can expose that bug only if each test input travels through those steps. If the runner instead sends its own request, built from a system prompt and a model string found in the codebase, the faulty code never executes. The claude-api skill's eval workflow warns against this practice, which it describes as reconstructing the Claude API call.